A school district's Python service translates lunch menus with Claude. Its single catch-all handler prints "something went wrong" for every problem, so nobody can tell a busy moment from a cut-off menu.

The Anthropic Python SDK lets the service split these apart. A successful Messages API call returns a response whose `stop_reason` field explains why generation ended, so that check goes inside `try`. A failed request raises `anthropic.APIStatusError`, which carries the HTTP `status_code`.

```python
client = anthropic.Anthropic()

try:
    response = client.messages.create(
        model="claude-opus-5-6",
        max_tokens=1024,
        messages=[{"role": "user", "content": "Translate into Spanish: bean tacos, rice."}],
    )
    if response.stop_reason == "max_tokens":
        print("Response was truncated")

except anthropic.APIStatusError as e:
    match e.status_code:
        case 429:
            print("Rate limit exceeded")
        case 500:
            print("Server error")
```

A truncated menu never reaches the `except` block, because `max_tokens` is a stop reason on a successful response. Status 429 signals an exceeded rate limit, and status 500 signals a server error.